**Decision guide: pipelines, infrastructure and what to leave untested**

This guide follows the `testing-strategy` skill in Anthropic's Engineering plugin, published in the GitHub repository anthropics/knowledge-work-plugins. It suits a team that runs a data pipeline and the infrastructure beneath it.

**Is the code worth testing?** The skill says to skip three categories: trivial getters/setters, framework code and one-off scripts. Effort goes instead to business-critical paths, error handling, edge cases, security boundaries and data integrity.

**Is the component a data pipeline?** If so, the skill points to three checks. Input validation is the first and transformation correctness is the second. The third is idempotency testing, which confirms that running an operation again produces the same result as running it once.

**Is the component infrastructure?** In that case the recommendations change to smoke tests, chaos engineering and load tests. A smoke test is a quick check that basic functions work, chaos engineering injects failures deliberately, and a load test puts the system under heavy demand.

**What should be written down?** The skill directs Claude to record these decisions in a test plan. The plan says what to test, gives the test type for each area, sets coverage targets and supplies example test cases. For this team, the pipeline area would list idempotency tests among its types and the infrastructure area would list load tests among its own.

**What about tests the team already has?** The skill also tells Claude to identify gaps in existing coverage. A pipeline with transformation tests but no input validation tests is missing one of the three recommended checks.